**We route Claude Code through our own gateway, which passes the request body through untouched. So why "Extra inputs are not permitted"?**

Forwarding the body isn't enough. Claude Code sends beta-only body fields, such as `context_management` and tool search's `defer_loading`, together with an `anthropic-beta` header that enables them. If your gateway passes the body along but drops that header, the API sees fields it doesn't recognize. Configure the gateway to forward the `anthropic-beta` header.

A second gateway setup causes the same error. When the gateway hands an Anthropic-format body to an upstream that uses a different schema, that upstream rejects such fields.